The first version of a travel planner prints whatever Claude returns, and its developer is puzzled by a reply that promises to check the weather and then gives no forecast. The reply is a request for his code to act.

When Claude calls a client tool through the Claude API, `stop_reason` is `tool_use` and the content holds one or more `tool_use` blocks, possibly after some text:

```json
{
  "id": "msg_01Aq9w938a90dw8q",
  "model": "claude-opus-5-6",
  "stop_reason": "tool_use",
  "role": "assistant",
  "content": [
    {"type": "text", "text": "I'll check the current weather in San Francisco for you."},
    {"type": "tool_use", "id": "toolu_01A09q90qw90lq917835lq9",
     "name": "get_weather",
     "input": {"location": "San Francisco, CA", "unit": "celsius"}}
  ]
}
```

`name` says which tool to run. `input` carries the arguments and conforms to that tool's `input_schema`. `id` uniquely identifies this one call, so he should keep it to match the result to the call later.